Marking earnings dates with vertical lines on a Chart.js price chart depends on an annotation plugin, and the report template of the S&P Global plugin's earnings-preview-beta skill treats loading it from a CDN as insufficient: explicit registration is also required. Once its script tag has loaded, the plugin can be read as a global on `window`, so the template passes it to `Chart.register` when it is present. The plugin is chartjs-plugin-annotation.

```js
if (window['chartjs-plugin-annotation']) { Chart.register(window['chartjs-plugin-annotation']); }
```